Visitors chat with a museum guide app as they walk, and on entering the children's gallery the tone should become simpler. The app's message builder already emits both strings and block arrays, and the developer wonders whether operator instructions need a special format.

They don't. In the Claude Messages API, a mid-conversation system message accepts the same `content` forms as `user` and `assistant` turns. Either of these is fine:

```json
{ "role": "system", "content": "The visitor is now in the children's gallery. Use simple words." }
```

```json
{
  "role": "system",
  "content": [
    { "type": "text", "text": "The visitor is now in the children's gallery. Use simple words." }
  ]
}
```

The instruction applies from the point in `messages` where it sits and onward. It needs a supported model, such as Claude Opus 5.6, and a valid position: directly after a `user` turn (or an `assistant` turn ending in a server tool result), and either last or followed by an `assistant` turn.